Kenji, a technical writer, keeps reusable prompts and helper agents in a folder called `docs-kit`, which he attaches with `claude --add-dir ../docs-kit`. Mid-session he edits three files there. One change shows up, two do not, and a command named like one in his project seems to run the wrong version.

Claude Code treats the three types from an `--add-dir` directory differently:

| Type | Location | Live reload |
| :- | :- | :- |
| Skills | `.claude/skills/` | Yes |
| Command files | `.claude/commands/` | No |
| Subagents | `.claude/agents/` | No |

All three load, but only skills pick up edits through live reload. That explains why Kenji's skill changed while his command file and subagent did not. The name clash has its own rule: when the project and the added directory each define a command under the same name, Claude Code runs the project's command. A distinct name for the kit's command avoids the collision.